An overclaimed account of progress poisons every later round, the plan brief of `/math-proof:siege` (math-proof plugin) warns, and for that reason it tells the judge to be honest. Established results need a citation to the result file behind them, such as `round2_q3`. Promising partial work is noted, each dead end comes with the reason it is dead, and the gaps still separating the attempt from its goal are listed. The document that holds all this is the running summary.